# Diagnosing skills, commands and agents that Claude Code warns about

**Goal:** find out why Claude Code is refusing a skill or command, or warning about agent descriptions, and use debug output where it is needed.

**Step 1: identify the message.** Names reserved for the skills synced from your claude.ai account can't be used by your own items. Claude Code declines to load an item with such a name and shows `Not loaded: rename <path>, then restart`, followed by the name in question. The path is right there in the message, so you can rename the item and restart.

**Step 2: get the refused names.** The message `N skill or command names refused` tells you to run with `--debug` to see which names were refused:

```bash
claude --debug
```

Rename each refused skill or command, then restart Claude Code.

**Step 3: fix the log if it isn't written.** You may see `Debug log not written to <path>`. The message itself says how to fix the problem, so follow it. One such fix is restarting with another `--debug-file` path:

```bash
claude --debug-file ./claude-debug.log
```

**Step 4: check for the size warning.** `Agent descriptions are over the 15.0k-token limit` is a separate configuration warning about length and has no connection to reserved names. Claude Code shows it when agent descriptions exceed 15.0k tokens.